**Worked example: a catalog fastener with an uncertain cause**

This hypothetical run shows how the Claude for Manufacturing skill `supplier-escape-to-alternate-source` directs Claude.

An inspector reports failures in a purchased catalog fastener, and says, "a supplier caused this, find us an alternate." Root cause analysis in `root-cause-capa` finds evidence against the supplier, but another cause ranks higher. The supplier-caused flag, which passes the determination to sourcing, records that in `is_leading_candidate` and `competing_candidates`.

The flag has no approval yet, so the chain blocks and Claude reports that it needs an owner. When someone takes ownership, Claude asks for the name to record on the approval. The plugin's `shared/replies.md` does not let it take the name from the account. The flag is saved and summarised for the reader rather than pasted as raw YAML, and any memory blocks are written where the plant's memory lives.

With approval in place, step 4 builds the request for quote (RFQ), labelled as an exploratory search because the supplier is not the leading candidate. A catalog item has no drawing, so Claude writes a specification-based request. Had a drawing existed with one revision in the document library and another in the ERP, step 4 would have been a hard stop, since sending the wrong revision is the classic expensive error.

The standard quality clause set cannot be found. Claude lists the clauses on the fastener's current part record and flags the set as unverified.

Before putting an annual volume in the package, Claude checks how fresh the usage and demand exports are and states the window for each number. Old exports understate demand, and a bid priced on the wrong volume is unusable.